A competitor-monitoring tool on Claude Sonnet 5.6 ingests scraped web pages, and one contained hidden instructions aimed at the model. The developer deleted that text from the saved history but left the later thinking blocks, which hold Claude's reasoning from those turns, in place.

The cleanup is incomplete. With preserved thinking, removing injected text, secrets, or personal data from a history means also removing every thinking block after the first place that material appears. Claude then carries on without that reasoning. A block is tied to every earlier message, so one left behind after an edit fails the prefix check, and the request can get a 400 error.

How such material enters the conversation matters too. A file that the user wouldn't expect Claude to trust should be sent only in a `tool_result` block.